**Basic List Plugins request with curl**

List Plugins (`GET /v1/organizations/plugins`) in the Claude API lists an organization's Plugins, newest first. A basic call uses no query parameters, sends the `anthropic-version` header with the value `2026-10-21`, and passes the key as a Bearer token in the `Authorization` header. The endpoint is for Claude Enterprise organizations only and is unavailable where HIPAA readiness is enabled.

```bash
curl https://api.anthropic.com/v1/organizations/plugins \
    -H 'anthropic-version: 2026-10-21' \
    -H "Authorization: Bearer $ANTHROPIC_API_KEY"
```